**Does the estimate need a line for orchestration code?**

A contractor is quoting a fixed price for a landscaping firm's quote-preparation agent. One unknown is whether he must build the code that keeps Claude working step after step until a task is finished.

That code is the agent loop, and only one of the three Claude build paths makes the developer write it. With the Messages API, he writes the loop himself, so it belongs in the estimate, along with running his own tools and infrastructure. With the Claude Agent SDK, the loop is provided, and it runs in a process he operates. With Claude Managed Agents, Anthropic hosts the loop, as well as tool execution and the runtime. Choosing either of the last two removes loop-writing from his quote, while the Messages API gives him the most control.